**I figured the Cookbook tool evaluation uses a model as a judge, so near-misses get partial credit. True?**

That isn't how it grades. The Claude Cookbook "Tool evaluation" notebook (Python, September 10, 2025) scores each task with a plain string comparison inside `evaluate_single_task`:

```python
"score": int(response == task["response"]),
```

In this line `response` is the text extracted from the agent's `<response>` tags, and `task["response"]` is the expected answer from the evaluation file. The score is 1 when the two strings are identical and 0 otherwise, with nothing in between. Both values have surrounding whitespace stripped before the comparison, but any other difference in wording or formatting makes the task score 0.